# Decision guide: can you report by project tag, and with which request?

A project tag is a key and value, such as `cost_code` and `CC-4410`, that an organization places on a claude.ai project. Work through these questions before writing against the Usage and Cost Analytics API.

**1. Which kind of organization do you have?**
Grouping by project and grouping by project tag are both in beta, and both are limited to Claude Enterprise organizations with access to project tags. A Claude Console organization breaks cost down by workspace with the same API instead.

**2. Were the projects tagged when the work happened?**
If yes, grouping by tag will attribute that usage. If no, tagging today won't help past usage, because usage stays with the value its project held when it occurred. Tag each new project before anyone starts working in it.

**3. What should one row represent?**

| One row per | Group by |
| --- | --- |
| Tag value | `tags.claude_project[cost_code]` only |
| Project | `claude_project_id` only |
| Project and value combination | Both |

Substitute your own tag key for `cost_code`, and keep `claude_project` unchanged.

**4. Do you need everything, or one slice?**
For a single project or a single code, add a project or project tag filter.

**5. Is one figure for the period enough?**
If you need rows for each day, set `time_bucket_width` to `1d`.

**6. How long is the period?**
Each of these request shapes can cover up to 31 days, so a quarter takes several requests. Time buckets shorter than a day, and other dimensions, are governed by their own limits on grouping by project or project tag.

**7. Is code necessary at all?**
For totals or a CSV file only, the spend by project or tag page in claude.ai serves the periods that it offers.